`detail` is an option of `Query.getContextUsage()` that version 0.3.257 of the Claude Agent SDK for TypeScript added. The value `'summary'` answers from the last response's usage and local estimates, and it makes no per-category token-count API calls. The default value is `'full'`, which applies whenever the option is left out.

```ts
query.getContextUsage({ detail: 'summary' })
```

In this line, `query` is a `Query` object.